Physical AI, as the UST case study on claude.com describes it, is "intelligence built into the equipment and engineering processes that produce the things people use." The case study said that UST, a global digital transformation company working at the intersection of software and the physical world, was bringing Claude to physical AI through its partnership.